The maker of a quiz generator for online courses wants the agent's scripts to run on her own server. She assumes this means rebuilding the whole cycle of calling the model, reading its tool requests and calling it again.

Claude Managed Agents spares her that work. An environment, the place where an agent's tools execute, comes in two types. Under `config.type: "cloud"`, Anthropic runs the container. Under `config.type: "self_hosted"`, bash, file operations and code run on infrastructure that she controls.

Tool execution is the part that moves. The agent loop stays on Anthropic's orchestration layer, and tool inputs and outputs still flow to Anthropic's control plane so that the model can see results. The `web_search` and `web_fetch` tools run on Anthropic's servers in both types. Her side of the job is a container plus a worker process that picks up work and executes the tools.